Every AWS commercial region is supported by Claude Platform on AWS, and there are two direct ways to tell an SDK client which one to use. One is the environment:

```bash
export AWS_REGION='us-west-2'
```

The other is an option supplied at client creation, whose name depends on the language. C# uses `AwsClientOptions.AwsRegion`, Java and Rust call `.region()`, and Go has `AWSRegion`. TypeScript and PHP take `awsRegion`, while the Python form is `aws_region`.